A controller pointer obtained earlier may no longer be valid once a Zoom Windows Meeting SDK client has joined or left a meeting. For that reason the Zoom plugin in the knowledge-work-plugins repository from Anthropic tells developers to fetch controllers again from `IMeetingService` after either transition, for example by repeating `GetMeetingAudioController()` for the audio controller. The plugin's hierarchy guide names this rule "Re-get After State Changes".